Skill edits in Warp's self-improvement loop are handled like ordinary code changes. Skills are plain files, which agents are extremely good at updating, so each proposed update is reviewable, approvable and mergeable and can flow through a normal PR and code-review workflow. Once an edit is merged, the next run of the inner skill, the file holding the agent's domain knowledge and instructions, inherits the improvement.